**Q: I saw something called Clay in the Claude marketplace. What is it for?**

Clay is a prospecting tool listed in the Claude marketplace on claude.com, where its tagline reads "Find prospects. Research accounts. Personalize outreach". Those three phrases cover the job it is meant to do: locating potential customers, learning about the companies they work for, and tailoring the messages sent to them. The listing says you can prospect with Clay inside Claude and run deep company and contact research without leaving your conversation. In practice, that means the research is requested from the Claude conversation you already have open. The listing page has an "Add to Claude" button.